A town clerk's office holds council hearings on Zoom that run for three hours. The contractor who built their summarizer sends the whole transcript to a free model in one request. Short meetings go through, but the long hearings fail.

The Zoom plugin's guide to AI integration with RTMS, Zoom's feed of meeting audio and transcript data, describes this risk. The guide, found in the anthropics/knowledge-work-plugins repository, says that free models via OpenRouter (Gemma, Qwen and DeepSeek) have context limits, which cap how much text a model can take in at once. Because of those limits, long transcripts may fail.

Its suggested solution is "Chunk transcripts, summarize incrementally." For the contractor, that means splitting the hearing transcript into smaller pieces and building the summary step by step from those pieces, so that no single request carries the entire three hours of text.